The Slack × Claude Managed Agents quickstart in anthropics/claude-quickstarts offers a guided setup made of three commands:

```bash
cd managed-agents/slack
bun install
claude "walk me through setting this up"
```

The last command reads the project's `skill.md` file and drives the rest. Claude walks through the Slack app, the agent and webhook, the env vars and `bun run dev`, taking them in the order that works.